**Q: I'm new to this repo and a bit lost. The Managed Agents MCP server folder has `server.ts` and `server-http.ts`. Do I run both, or what's the difference?**

Pick one. The `managed-agents/mcp-server-typescript` quickstart in Anthropic's claude-quickstarts repository has a single tool set offered over two transports, meaning two ways for a client to reach the server:

- `src/tools.ts` registers the nine tools.
- `src/server.ts` wraps them in stdio. Claude Desktop or Claude Code spawns it as a local subprocess.
- `src/server-http.ts` wraps them in Streamable HTTP, which claude.ai reaches over the network.

Your choice depends on the client: stdio for Claude Desktop or Claude Code, Streamable HTTP for claude.ai.